# Migration guide: from two fixed Claude API requests to an agentic loop (Python)

Some tool-use scripts written with the Anthropic Python SDK send a request, run one tool, send one follow-up and print the reply. That design is only correct when Claude calls the tool exactly once. A real job often takes more: Claude may book an event, read the confirmation and then book another. Three edits turn such a script into an agentic loop, a `while` loop that keeps serving tool calls until Claude stops asking.

**Edit 1: stop rebuilding the history.** Create one `messages` list holding the user's request, append to it, and pass it as `messages=messages` so that every request carries all earlier context.

**Edit 2: add the loop condition.** Repeat while `response.stop_reason == "tool_use"`. Any other value ends the loop.

**Edit 3: move the follow-up request inside.** It becomes the last statement of the loop body and overwrites `response`. It repeats the arguments of the opening request, including `tools`.

In the code below, `tools` is your array of tool definitions, `run_tool` is your function that executes a tool by name, and `user_request` is the user's text.

```python
import json
import anthropic

client = anthropic.Anthropic()
messages = [{"role": "user", "content": user_request}]

response = client.messages.create(
    model="claude-opus-5-6",
    max_tokens=1024,
    tools=tools,
    tool_choice={"type": "auto", "disable_parallel_tool_use": True},
    messages=messages,
)

while response.stop_reason == "tool_use":
    tool_use = next(block for block in response.content if block.type == "tool_use")
    result = run_tool(tool_use.name, tool_use.input)
    messages.append({"role": "assistant", "content": response.content})
    messages.append({
        "role": "user",
        "content": [{
            "type": "tool_result",
            "tool_use_id": tool_use.id,
            "content": json.dumps(result),
        }],
    })
    response = client.messages.create(
        model="claude-opus-5-6",
        max_tokens=1024,
        tools=tools,
        tool_choice={"type": "auto", "disable_parallel_tool_use": True},
        messages=messages,
    )
```

This is the single-tool version from Anthropic's tool-using agent tutorial. Its `next(...)` expression takes only the first `tool_use` block of a response, and the `tool_choice` value with `"disable_parallel_tool_use": True` appears in both places: on the opening request and on each request inside the loop.